A developer experience manager has to design how colleagues will request automated code changes. Some requests touch every service in the company, while others are one-off fixes. One entry point for both feels wrong to her.

Spotify used two paths, according to Anthropic's case study. In both, engineers describe transformations in plain text rather than writing abstract syntax tree (AST) scripts, which had required specialized expertise.

For large-scale migrations, prompts are version-controlled in Git. Spotify's internal orchestration then triggers the Claude Code agent to execute the transformation across repositories. For individual tasks, engineers interact with an internal Slack bot that triggers the agent in the background.

At the time of the case study, hundreds of Spotify engineers were interacting with this background coding agent, which was built on the Claude Agent SDK.